**Someone on my team is in two Claude Enterprise groups with different caps. Which one do they get?**

That depends on a setting you control. Under Spending defaults, the Multi-group spend limit setting determines whether the higher or the lower limit applies to a user who belongs to several groups with different limits.

The comparison covers more than the group limits: the seat-type default limit is included in it too, so check that value when working out the result.

Other precedence rules still hold. If this person has an individual limit, it overrides group limits regardless of which is higher, and any org-wide limit remains the hard ceiling on spend.